**Exit code 1 in the PowerShell tool**

The PowerShell tool in Claude Code, currently in preview, can count exit code 1 as a normal result for seven commands. Six of them are searches, for which the code means that nothing matched:

- `grep`
- `rg`
- `egrep`
- `fgrep`
- `findstr`
- `git grep`

The seventh is `git diff`, where exit code 1 means that the files differ. An error may still be displayed when a `grep` or `rg` search is one piece of a longer command.